An online tutoring company has just copied the `data/` directory of its Claude Enterprise MCP tunnel back from a backup. The install uses Docker Compose, and the engineer wonders whether the restored files are ready to use.

One item needs attention first: the restored server certificate can be expired. She updates it using the first case below that matches her host, checking from the top.

1. **Her own server certificate:** she copies in the current one with the copy command used when setting up the certificates.
2. **An added host:** she copies the certificate from the first host.
3. **The first host:** she runs the renewal command from the deployment directory.

```bash
docker compose run --rm -T setup renew-cert --output=dir:/data --renew-before=720h
```

Order matters. A first host that uses the company's own server certificate matches case 1, so it gets a copy and no renewal. She then creates both containers again.